**Q: Some tool names in the D&B Hoovers connector for Claude are lowercase with underscores. Which are those?**

Those are the connector's four link tools. The Claude marketplace listing for D&B Hoovers, which brings D&B commercial intelligence into Claude, gives them as:

- `corporate_overview_link_tool`
- `finance_geo_segment_report_link_tool`
- `financial_health_report_link_tool`
- `standardized_financial_reports_link_tool`

All four end in `_link_tool`. Three have a finance term in the name, and the remaining one refers to a corporate overview. They count toward the connector's total of 24 tools. The other 20 follow a different naming style, with capitalized words run together, as in `CompanySummaryTool` and `ReportingTool`.